A freight company is moving its dispatcher assistant to Google Cloud. The developers already get cheaper retries after a refusal on the Claude API and wonder whether that survives the move.

It does. Fallback credit, which bills a retry on another model at cache read prices when the retry sends the refusal's credit token, is in beta on these platforms:

- Claude API
- Amazon Bedrock, including bedrock-runtime
- Claude Platform on AWS
- Claude Models on Google Cloud, both Anthropic managed and Google managed
- Microsoft Foundry

The choice between the two Google Cloud offerings matters. On Claude Models on Google Cloud (Google managed), as on Amazon Bedrock, there are no workspaces, so the token is bound to the caller identity. The beta header is `fallback-credit-2026-07-01`, and the cache read price depends on the model.